**Where `CLAUDE_CONFIG_DIR` and `CLAUDE_CODE_TMPDIR` go**

An IT administrator, Yusuf, is preparing Mac, Linux, and Windows machines for a team that runs local sessions in the Code tab of Claude Desktop. His checklist includes `CLAUDE_CONFIG_DIR` and `CLAUDE_CODE_TMPDIR`, and he planned to enter both alongside each project's other variables.

These two Claude Code variables don't go in a saved environment, the selector entry that normally carries variables for local sessions. They are set in one of the places used for dev server variables:

- **macOS and Linux:** export the variable in the shell profile.
- **Windows:** add it to the user or system environment variables.
- **Any platform:** save it in the local environment editor, if it can be opened. The editor is behind the gear icon on the entry for your own computer, not the one on a saved environment.

Afterward, Yusuf quits and reopens Desktop on each machine.